**`Error loading shared library ld-linux-x86-64.so.2` in Claude Code**

```text
Error loading shared library ld-linux-x86-64.so.2: No such file or directory
```

This message, when it appears on Linux after installing Claude Code, points to a possible binary mismatch. Claude Code has a binary variant for systems that use glibc as their C library (libc) and another for systems that use musl, and the installer may have downloaded the one that doesn't fit the machine. A missing `ld-linux-aarch64.so.1` suggests the same cause. The first step toward a fix is finding out which libc the system actually runs.